`Display.Summarized` is the value that a C# request uses to receive thinking text from Claude models that leave it out by default. On Fable 5/5.1/5.2, Mythos 5/5.1/5.2, Opus 4.7+ and Sonnet 5+, the thinking display defaults to omitted, and the thinking text comes back empty. In the Anthropic C# SDK, the opt-in is made through the `Display` property of `ThinkingConfigAdaptive`.

```csharp
var parameters = new MessageCreateParams
{
    Model = "claude-opus-5-6",
    MaxTokens = 16000,
    Thinking = new ThinkingConfigAdaptive { Display = Display.Summarized },
    Messages = [new UserMessageParam { Content = "Solve: 27 * 453" }],
};
```